Computer use, which lets Claude open apps and control your screen, is available on different platforms depending on the interface. In the Claude Code CLI it is enabled via `/mcp`, on macOS. Claude Desktop offers app and screen control on both macOS and Windows. The Linux desktop app, which is in beta, doesn't have Computer Use yet.